**How to Kick Off and Pace an Onboarding with tres-onboarding**

The tres-onboarding skill, part of the TRES Finance plugin for Claude Code, gives Claude instructions for bringing a new entity, customer or account into TRES Finance. It sets out a procedure for the opening of the conversation and for moving between steps.

**1. Confirm intent.** Make sure the user has explicitly asked for a full onboarding. When the request could be read either way, ask whether they want the full flow or only help with a specific step.

**2. Collect context in plain text.** Ask for three things:
- the name of the entity, customer or account
- any wallets or exchange accounts the user already has ready, whether as a file, a list or in some other form
- whether the user has a target date in mind for the onboarding

**3. Present the roadmap.** Show all eight steps in the chat before beginning, so the user knows what lies ahead.

**4. Work through the steps in order.** After each one, briefly summarize what was accomplished and ask whether the user is ready to move on. A step that isn't relevant can be skipped by the user; rollup rules, for example, are not needed when there are no high-volume wallets.

**Keep the kick-off and the transitions text-only.** The skill rules out show_widget, HTML widgets, interactive forms, AskUserQuestion widgets and any other visualization tool while gathering context or presenting the roadmap, and it requires step transitions to be plain text too. Its reason is speed: building a widget just to ask for a name and a wallet list adds unnecessary latency. Visualizations are fine later, when a sub-skill (the dedicated skill for one step) needs them, as with balance validation dashboards or recon gap tables.